A support engineer at a laboratory software firm gets a ticket: a customer sent a patient and a result together, received an error, and asks whether the patient was saved anyway and which record was at fault.

The customer used a FHIR transaction, an all-or-nothing Bundle. In the bundle reference of the `fhir-developer` skill in Anthropic's Claude for Healthcare plugin, a failed transaction returns HTTP 400 Bad Request and the entire transaction is rolled back, so the patient was not kept. The body is an OperationOutcome, a resource that lists the issues found. The skill's example concerns a missing `Observation.status`:

```json
{
  "resourceType": "OperationOutcome",
  "issue": [{
    "severity": "error",
    "code": "required",
    "diagnostics": "Observation.status is required",
    "expression": ["Bundle.entry[1].resource"]
  }]
}
```

The engineer reads `"diagnostics"` for the message and `"expression"` for the failing entry, here `Bundle.entry[1].resource`.